Claude Console, Cowork in the cloud, and beta features such as Claude Docs, Claude Slides, Claude Design, and Claude in Office share one trait for Anthropic's commercial customers: they are excluded from the agreement that covers Anthropic's HIPAA-ready services. Coverage also stops at the organization boundary, so one organization's acceptance does not extend to a second organization. Both limits belong to Anthropic's Business Associate Agreement (BAA), which applies only to the one organization that accepted it.